The designer on Oliver's team delivers every screen in Figma. Oliver, who builds the interface with Claude Code, has been describing those mockups in words, and details keep getting lost in his descriptions.

A better route is figma-context-mcp, which exposes Figma designs to Claude. It is one of many existing MCP servers. MCP, the Model Context Protocol, is how Claude Code connects to external services, and the client for it is already built into Claude Code. Oliver stops any running session and uses `claude mcp add`, giving it a name for the server (the name is up to him) and the command that starts it. He then restarts Claude Code, which connects to the server automatically. From that point, the Figma designs are exposed to Claude without passing through his retelling.